Zoom's Device Authorization flow, the OAuth flow for devices without browsers, refreshes its tokens the same way as User Authorization, according to the zoom-oauth skill of the partner-built Zoom plugin in anthropics/knowledge-work-plugins. The app sends its refresh token with the `refresh_token` grant:

```bash
POST https://zoom.us/oauth/token?grant_type=refresh_token&refresh_token={REFRESH_TOKEN}

Headers:
Authorization: Basic {Base64(ClientID:ClientSecret)}
```

If the refresh token itself has expired, the app restarts the device flow from Step 1, which is the request for a new device code.